**Reading group settings and updating group policies in Zoom Phone**

A group's phone settings in Zoom Phone are fetched with GET `/phone/groups/{groupId}/settings`, whose operation ID is `getGroupPhoneSettings`. Group policies use a path that also carries a policy type:

```
/phone/groups/{groupId}/policies/{policyType}
```

A GET there gets the policy details (`GetGroupPolicyDetails`), and a PATCH updates the policy (`updateGroupPolicy`). Those three calls are the whole of the Groups tag in the Zoom plugin's Phone API reference in anthropics/knowledge-work-plugins.